**Monitor-only detection of sensitive data in Claude Enterprise**

When a secret, a piece of source code, or personal (PII), health (PHI), or payment card (PCI) data turns up in a Claude Enterprise chat or uploaded file, a monitor-only integration can detect it. Alerts for admins, notifications for end users, and an audit trail come with it, handled in the workflow used for other SaaS connectors. This is Nightfall AI's integration, built on the Claude Compliance API, and the Nightfall AI setup guide explains how to connect it.